**Our service is written in Go. Are we locked out of Claude Code's agent loop because the Agent SDK doesn't cover our language?**

You aren't. The Claude Agent SDK itself is offered in Python and TypeScript, but any other language can drive the same agent loop by launching the Claude Code CLI as a subprocess. Two options are needed on that command: the `-p` flag and `--output-format json`. Your Go service would start the CLI process with both of them and read the JSON output it returns. This route applies equally to any language outside Python and TypeScript, so long as your program can spawn a subprocess. If part of your stack is already in Python or TypeScript, that part can use the Agent SDK library directly.